**Long subagent instructions in Claude Code scripts**

Instructions for subagents sometimes grow beyond what is practical to type as a command-line argument. In a non-interactive Claude Code run started with `-p`, you can save them to a file such as `subagent-rules.txt` and point `--append-subagent-system-prompt-file` at it, which adds the contents to subagent system prompts:

```bash
claude -p --append-subagent-system-prompt-file ./subagent-rules.txt "query"
```

Without `-p` the option doesn't apply. Pick one form per command, because this flag and the inline `--append-subagent-system-prompt` can't be used together.